Of the 25 charts that Anthropic's initiating-coverage skill requires for an equity research report, four are singled out under the heading "4 MANDATORY CHARTS (Must be present)". Two show revenue: a stacked area by product (chart_03) and a stacked bar by geography (chart_04). The other two concern valuation: a heatmap of DCF (discounted cash flow) sensitivity (chart_28) and the valuation football field, which draws valuation ranges as horizontal bars (chart_32). This rule comes from Task 4 of the skill, which ships in the equity-research plugin of the financial-services repository.